Tseha, a Claude marketplace listing that delivers an organization's development standards to Claude, includes design tokens among the things it provides. The tokens cover five kinds of theme value: colors, typography, spacing, radius and shadows. Tseha's listing gives the reason for supplying them, which is that styling should use the organization's real theme values instead of hardcoded ones.